**Seeing which `ClaudeAgentOptions` field a capability sets**

To learn what changes in `ClaudeAgentOptions` when a capability of the Python Claude Agent SDK is turned on, workshop attendees read one function. Its blocks each connect an enabled capability to the precise options field that is filled in for it. Everything else in the `anthropics/agent-sdk-workshop` repository exists to bring attendees to the point of reading it. The function is `build_options()`, and it is located in `01-guided-demo/agent.py`.